A central security group at a ski-resort operator owns one Google Cloud project containing only encryption keys. The resort's guest-messaging assistant calls Claude from a different project, which also holds the storage bucket. The assistant's developer prepares ownership paperwork for her own project alone, reasoning that the key project never talks to Claude.

She is setting up Enterprise Frontier Safeguards (EFS), the beta feature on Google Cloud's Agent Platform that holds encrypted copies of covered prompts and responses in Cloud Storage buckets. Its data controls API (beta, on the Claude API) requires proof of ownership for each project that sends requests and each project that holds a key or bucket. Holding the Cloud KMS key puts the security group's project in scope, so both projects need proof.

The API also requires Anthropic's approval and a Claude Console organization not managed through a cloud provider. The account team's setup guide explains how to meet these requirements.